**Q: I maintain the image our Claude Code runners use. Must I roll out a new build and wait for developers to report breakage, or can I check it beforehand?**

You can check it first. A Claude Code self-hosted environment can be tested end to end with a CI smoke test that verifies a runner image before you promote it.

The runner is the program on hosts inside your network that executes cloud sessions, the same idea as a self-hosted CI runner. It claims a session from the environment's queue, clones the repository the developer chose, and starts a Claude Code process on your host. Self-hosted environments are in public beta, available on Team and Enterprise plans, and off by default.